**Q: `list_agents` and `send_to_agent` came up while we were discussing our Claude Managed Agents setup, but we never defined either. What are they?**

They are the two delegation tools that a coordinator's thread receives in a multiagent session (beta). The coordinator is the agent with `multiagent` configured, and its thread is its own context-isolated event stream. `list_agents` shows it the roster of agents it can use. `send_to_agent` gives a roster member a task or sends that member a message.

You write no orchestration code for them: the tools are supplied automatically and the coordinator decides when to call them. Subagents see none of the coordinator's conversation, so each task it sends has to carry the paths, constraints and report format that the subagent needs.